Every player report in an online game's moderation queue has to end in a call to one labeling tool. The developer tried requiring that call while giving Claude Sonnet 4.6 a fixed reasoning budget, got an error from the Claude API, and fell back on asking for the tool in the prompt.

The error has a known cause. Requiring a tool call is forced tool use, and it returns an error when combined with extended thinking, meaning `thinking.type` set to `"enabled"` with `budget_tokens`. Extended thinking is also deprecated on Claude Sonnet 4.6.

Adaptive thinking (`thinking.type` set to `"adaptive"`, depth set through `output_config.effort`) changes the rule without making a blanket promise: whether forced tool use works depends on the model. Before dropping the prompt workaround, the developer should confirm the behavior for the exact model the queue calls, and confirm it again after any later model change.